The `tres-request-skill-update` skill in the TRES Finance plugin for Claude Code has follow-up questions for praise and for feedback that fits no other category. With positive feedback, Claude is instructed to ask what specifically worked well, whether anything was a pleasant surprise, whether there was a workflow or use case where it really shined, and whether the user would change anything to make it even better. With general feedback, Claude asks what part of the experience the user is reacting to, whether anything was confusing or unclear, and what would have made it better.